An interior designer named Claire paid for a distinctive typeface on her website and hopes that her reports will use it too. She asks what decides whether they can.

The test is Google Fonts. In Anthropic's Small Business plugin, the onboarding skill smb-onboard tells Claude to note a font-family declared on the owner's site if one is easy to find, and to apply it only if it resolves on Google Fonts and the owner has confirmed. When it doesn't resolve, Claude is to skip it and keep the house default font silently. The skill adds two prohibitions: never fight the CSP (content security policy), and never show a broken font as if it worked. If Claire's typeface doesn't resolve there, her artifacts keep the default font.